Kashyap Coimbatore Murali's Claude Code ROI guide, in the anthropics/claude-code-monitoring-guide repository, argues that teams probably already understand the need for developer productivity tools and that what they need now is telemetry, meaning usage and cost data that Claude Code reports. He frames that need as three questions: "Are developers actually using it? Which teams are getting the most value? What's our real cost per feature or bug fix?"